**Writing `if status == "terminated": mark_success()` for our Claude Managed Agents batch runner. Any catch?**

There is one. `terminated` is reached in two ways: on completion, or because of an unrecoverable error. Both leave the session in the same irreversible, unusable state, so your check would record failed runs as successes. The reverse check is equally unreliable, because `terminated` does not by itself mean failure.

Fetch the session to tell the two outcomes apart. Also watch the event stream for `session.error` events while the session is alive. Claude Managed Agents surfaces errors as those events rather than as a status value, so comparing status strings alone won't tell you which runs ended on an error.